**`env_` or `ccpool_`: which field takes these IDs in Claude Tag?**

An ID starting with `env_` identifies an environment, which must be active, and one starting with `ccpool_` identifies a self-hosted runner pool. Either can decide where Claude Tag sessions run, though restricted pools follow separate rules. Both go in `environment_id`, written `EnvironmentID` in C# and Go, `environmentId` in Java and `environmentID` in PHP. The beta Claude Tag API, for Claude Enterprise organizations only, doesn't recheck a stored ID, so it is still returned after the environment changes.